**MCP server runs on my host, tunnel runs in Docker. I get `dial tcp ...: connect: connection refused` for `host.docker.internal`. Could rootless Docker be to blame?**

Yes, that is the cause named by the `/create-docker-mcp-tunnel` command in the mcp-tunnels plugin (anthropics/claude-plugins-official). Rootless Docker can't reach the host's network namespace, so the containers of your Anthropic MCP tunnel cannot connect to a process running directly on the host through `host.docker.internal`.

The fix is to run the MCP server as a Compose service instead of a host process. Add its service to the same `docker-compose.yaml` so it shares the Compose network with mcp-proxy, the proxy container that routes tunnel traffic to your upstream server.